An event-planning tool runs venue, catering and transport helpers inside one multiagent Claude Managed Agents session with a spending limit. The developer wants to know when any helper stalls, and whether money is the cause.

The webhook `session.thread_idled` reports this for child threads only. It fires when a subagent thread waits for input, or when it pauses because the session reached its budget cap.

If the whole session pauses at the cap, a `session.status_idled` webhook also fires, and the stream's `session.status_idle` event carries `stop_reason: budget_reached`. There is one exception. When another thread is waiting on a tool ask, that ask outranks the cap at the session level. The catering helper can thus be paused by the budget while the transport helper's pending tool ask takes precedence, so a session-level reason other than `budget_reached` does not rule out the cap.